A detailed chart 2,576 pixels wide on its long edge, followed by a written analysis of up to 128k output tokens, fit within the limits of the model Anthropic launched on May 28, 2026. The high-resolution image ceiling was the same one that Claude Opus 4.7 had. Anthropic called the new release its most capable model at that time. It was Claude Opus 4.8, identified in API requests as `claude-opus-4-8`.